**Six mistaken assumptions about the Anthropic Rust SDK, corrected**

*"Any recent compiler will do."* The minimum for this Claude API library is Rust 1.94.1.

*"Minor updates are always compatible."* That doesn't hold while the SDK is in beta. A minor release ahead of version 1.0 may introduce breaking changes.

*"The `anthropic` crate is the only thing to install."* A project also adds the Tokio runtime, with two features enabled, and the basic program starts from an async `main`:

```bash
cargo add tokio --features macros,rt-multi-thread
```

```rust
#[tokio::main]
async fn main() -> anthropic::Result<()> {
    Ok(())
}
```

*"Effort is configured together with thinking."* They go through separate methods on the `MessageCreateParams` builder. Adaptive thinking uses `.thinking()`, while effort lives inside the output config:

```rust
let params = MessageCreateParams::builder()
    .model(Model::ClaudeOpus5_6)
    .max_tokens(1024)
    .messages([MessageParam::user("Plan a three-day hike.")])
    .thinking(ThinkingConfigAdaptive::new())
    .output_config(OutputConfig::new().effort(EffortLevel::High))
    .build();
```

*"All image constructors have the same arguments."* The two that carry the image data also need a media type, and the URL form doesn't:

```rust
let chart = tokio::fs::read("chart.png").await?;
let a = ImageBlockParam::from_bytes(chart, Base64ImageSourceMediaType::Png);
let b = ImageBlockParam::from_base64("iVBORw0KGgo=", Base64ImageSourceMediaType::Png);
let c = ImageBlockParam::from_url("https://example.com/photo.jpg");
```

The first line shows how a local file becomes the bytes that `from_bytes()` expects.

*"A document's contents must be included in the request."* A file that has already been uploaded can be named by its ID with `DocumentBlockParam::from_file_id("file_abc123")`. That is one of four ways to create images and documents; the others start from bytes, from a URL or from base64 data.